**Context pressure as a bottleneck**

Context pressure may be the bottleneck when an agent routinely uses large amounts of context and its performance is degrading. Anthropic lists this, under "Approaching context limits," as one signal of outgrowing a single agent in "Building multi-agent systems: When and how to use them," dated January 23, 2026. The article adds a qualification: recent advances in context management, such as compaction, are reducing this limitation by allowing single agents to maintain effective memory across much longer horizons.